**Refresh tokens in Linked billing: automatic, or opt-in? Any catch if I decide later?**

They're opt-in. The OAuth scope for Linked billing (a Claude Platform beta) is `billing:attribution`. To receive a refresh token as well, put both values in the `scope` field of your pushed authorization request:

```python
"scope": "billing:attribution offline_access",
```

That requires **Offline access** to be turned on for your app. Not every integration needs a refresh token; it depends on how your back end bills.

Deciding later does have a consequence. A connection is the link between a customer's Claude organization and one of your user profiles. If you add `offline_access` for a customer who is already linked, a new connection is made, and it replaces the earlier one.